**`agent_id`: the calling agent, with one exception**

`agent_id` holds the ID of the agent making the call, for example `agent_011CYm1BLqPXpQRk5khsSXrs`. Anthropic sets this claim in the workload authorization grant, the JWT that lets an agent in Claude Managed Agents request an MCP access token under its own identity. In the case of an inline agent or an outcome evaluation, the claim carries the ID of the session's agent. Workload authorization grants are in beta and available by request.